Bringing the valuation methods together takes six columns in the final equity research report: Method, Low Case, Base Case, High Case, Weight and Weighted Value. Discounted cash flow (DCF) and comparable companies (Comps) are the methods listed, with Precedent Transactions added only if applicable. A mandatory football field chart is inserted with the table. In Anthropic's financial-services repository, the initiating-coverage skill's Task 5 (Report Assembly) names this step of Phase D the Valuation Summary.